Being refused access by the beta Claude Tag API, open to Claude Enterprise organizations only, isn't always the key's fault. If your organization has a customer-managed encryption key (CMEK), simply reading a Bundle's plugins, repositories, domain entries, or credentials can be denied, as can changing them, so ask your Anthropic account team about the restrictions. If the call started in a Claude sandbox with restricted network access, rerun it elsewhere. Those are the causes to check when no error code appears. An error code instead signals the wrong key type, missing scopes, or a change the organization can't make. All of these arrive as `403`.